An event-ticketing company runs live chat replies on an older Haiku model and sales-data analysis on an older Sonnet model. A developer assigned to modernize both assumes that the newest versions will act exactly like the old ones.

That assumption needs checking. On Claude Platform, Claude Sonnet 5.6 is the latest Sonnet model and Claude Haiku 5.5 is the latest Haiku model. Both come with documented breaking changes and behavior differences, and Claude Haiku 5.5 also brings new features.

The two models still match the jobs: real-time applications are an example use case for Claude Haiku 5.5, and data analysis is one for Claude Sonnet 5.6. Before switching, the developer reads up on each model's breaking changes and behavior differences, builds benchmark tests for chat and for analysis, and runs them with the company's actual prompts and data to compare accuracy, response quality and edge cases.